The `tres-request-skill-update` skill of the TRES Finance plugin for Claude Code tells Claude to apply a redaction pass to every message before including it in the conversation excerpt submitted with feedback. There are four rules:

- `Bearer [A-Za-z0-9._\-]{20,}` is replaced with `Bearer [REDACTED]`.
- Standalone 64-character hex strings are replaced with `[REDACTED_HEX]`.
- File paths matching `/Users/<name>/` or `/home/<name>/` are replaced with `/Users/[REDACTED]/`.
- Apparent BIP-39 mnemonic phrases (12–24 dictionary words) are removed.